Architectural decisions made decades ago still constrain digital transformation initiatives across industries, in Anthropic's view. Falling developer productivity, difficulty acquiring and retaining talent, and growing technical debt and security risks are traced back to one root cause, which Anthropic names as legacy engineering practices. The diagnosis closes the chapter "Three trends blocking digital transformation" in Anthropic's Code Modernization Playbook.